**Q: Most of our usage fits inside our seats, so overage numbers tell me little. Is there a dollar value for skill usage regardless of who paid for it?**

Yes: `attributed_list_price` in the Claude API's Get Skill Usage response (`GET /v1/organizations/analytics/skills`), available on a Claude Enterprise plan with a `read:analytics` key. It is the list-price, or rate-card, value of the member requests attributed to the skill. It reflects usage value however that usage was funded, so seat-covered usage counts, unlike in `estimated_overage_spend`.

Two cautions apply. The amount is undiscounted and does not tie to billed spend or to your organization's spend reporting, so don't reconcile it against invoices. It also draws only on Claude Code, Cowork and Office Agent requests, with nothing from claude.ai chat.